`sessions.create()`, `events.stream()` and `events.send()` are the typical Anthropic SDK calls for the data plane of the Claude API. The data plane consists of two dynamic resources, sessions and events. These calls live in application code and run on every task or every turn: the application opens a session per task, streams the events and reacts to tool calls as part of the product.